Five skills for Etsy sellers, check-sale-profit, choose-sale-dates, find-discount-limit, price-change-check and profit-by-listing, come packaged together with a connector that reaches mcp.makebox.ai. That connector is called Makebox. The package holding the connector and all five skills is Sale & Profit Check for Etsy, a Claude marketplace plugin for working out profit ahead of an Etsy sale.